The reference named "Cloud platform pricing" belongs to the Claude Platform documentation, which Anthropic maintains. It supplies Anthropic's pricing details for people who reach Claude through Amazon Bedrock, including through the `bedrock-runtime` endpoint with its `InvokeModel` and `Converse` APIs. It is separate from what AWS publishes, namely the Amazon Bedrock pricing page and the Bedrock pricing guide.